A designer tries to delete "buy milk" from a notes panel in his Claude Code terminal. Each row starts with an `x`, so he types the letter, and the note stays. He also spots a `✕` on the panel's top border and wonders if that one clears the list.

The panel is a pane drawn by a mod, a plugin that adds its own interface. The `x` on each row is the text of a `Button` with `label: 'x'`, and a label is not a hotkey, so typing the letter doesn't press it. To delete the note, he presses Tab until that row's `x` button has the focus, then presses Enter. A button responds to a single key when the mod gives it a `hotkey` prop.

The `✕` on the top border isn't part of the mod's list. It is Claude Code's own mark for closing the pane.